Four kinds of permission remain to be handled once the second `make deploy-infra` pass finishes on a new fork. ECR, Bedrock inference profiles and CloudWatch Logs each call for an inline policy on the AgentCore execution role. SSM access is conditional and needs adding only when it is missing. These items close the infrastructure deployment stage of the new-fork checklist in LEARNINGS.md, part of the archived repository anthropics/riv2025-long-horizon-coding-agent-demo.